**How should I type-annotate the browser approval hook, and do I throw to deny?** *My linter wants a signature. I use both SDKs.*

You deny by returning false. The `confirm` callable in Claude's browser toolset (beta) takes a `BetaConfirmContext` and yields a boolean. In Python its type is `Callable[[BetaConfirmContext], bool]`, where `True` lets the call run and `False` refuses it. In TypeScript it can be asynchronous, resolving to `true` or `false` with the same meanings. These minimal callables refuse one member and approve the rest:

```python
def confirm(context: BetaConfirmContext) -> bool:
    return context.member != "file_upload"
```

```typescript
const confirm = async (ctx: BetaConfirmContext): Promise<boolean> =>
  ctx.member !== "file_upload";
```

The SDK calls your function before every call that's about to run, so it has to give an answer for every member.